An organization on an Enterprise plan that wants a managed version of Claude for iOS has one available under the name Claude for Intune. The managed nature of the app shows in how updates work: provided that the organization installed it through Intune, its IT team controls when the app updates on employees' devices.